An application with many customers does not need a separate agent config per customer to give each one distinct long-term memory in Claude Managed Agents. The agent definition stays single, and what varies is the collection of saved text documents that a given session mounts. The same arrangement works for teams or projects. Each of them gets a memory store (public beta) of its own, and the application attaches the right one through `resources[]` when it creates the session, the only time a store can be attached.